Two kinds of settings can be applied to the agent toolset in Claude Managed Agents (beta): a default permission policy for the toolset, and switches for individual tools. For a job with no need for the web, the `web_fetch` and `web_search` switches stay off. The Anthropic Java SDK takes the policy through `.defaultConfig(...)` with `BetaManagedAgentsAgentToolsetDefaultConfigParams`, and each switch through its own `.addConfig(...)` call.

```java
var defaults = BetaManagedAgentsAgentToolsetDefaultConfigParams.builder()
    .permissionPolicy(BetaManagedAgentsAutoPolicy.builder().build())
    .build();

var toolset = BetaManagedAgentsAgentToolset20260401Params.builder()
    .defaultConfig(defaults)
    .addConfig(BetaManagedAgentsWebFetchToolConfigParams.builder().enabled(false).build())
    .addConfig(BetaManagedAgentsWebSearchToolConfigParams.builder().enabled(false).build())
    .build();
```